**Compaction that keeps the summarized messages**

Suppose your code adds a compaction block to a Claude API conversation but leaves in the messages that the block summarizes. With preserved thinking, on models such as `claude-sonnet-5-6` and `claude-opus-5-6`, this mistake can make a thinking block fail the prefix check, the test that what precedes the block still matches what it recorded. It is one cause of a 400 error that points to no specific difference. In that case, finding the change means comparing your requests by hand. The error text to recognize is "The block is bound to a different conversation".